**Q: I keep a mix of Word files and PDFs in Voltn, and some have been revised several times. Am I right that Claude can summarize those, even an older draft?**

Yes, that is right. The Voltn connector, which links Claude to the European file sharing and collaboration platform Voltn, lets Claude read and summarize files stored there. The formats named in its Claude marketplace listing are Word, PDF and text documents. Earlier versions of those files are included, so you are not limited to the current copy. You could ask Claude, in natural language, to summarize a PDF as it stands today or to read a previous version of a Word document.